**Session update gets rejected whenever I include `vault_ids`. Bug?**

It's expected behavior. In Claude Managed Agents (beta), `vault_ids` names the vaults (credential stores) that a session uses, and you can set it only at session create time. Session update doesn't accept it. The SDK docstring for the field says: "Not yet supported; requests setting this field are rejected."

Remove `vault_ids` from your update request. If the work needs a different set of vaults, create a new session with the right `vault_ids`. In practice, this means working out which MCP servers and external APIs the agent will authenticate to before the session starts, and attaching the matching vaults in the create call.